How much of a cached Claude prompt is lost after an edit depends on how early the edit falls. A change in `messages` affects only that level, and a change in `system` takes `messages` with it. Renaming a tool, or altering its parameters or description, leaves nothing valid at all. This cascade comes from the prompt caching hierarchy `tools` → `system` → `messages`, where invalidation spreads from the changed level to all subsequent ones.